**`redirectHost` in `bootstrapOidc`**

`redirectHost` is a field of `bootstrapOidc`, the Claude Desktop key that configures PKCE sign-in through a separate identity provider for a bootstrap server. By default the app sends `http://127.0.0.1:<port>/callback`, so the registered redirect URI should use `127.0.0.1` rather than `localhost`. Setting `redirectHost` to `localhost` is for identity providers that accept only `localhost` in a registered redirect URI. In that case, register `http://localhost/callback`, or `http://localhost:<port>/callback` if a redirect port is set.